**Decision guide: where intent lives and what a merge does**

Anthropic's AI-native SDLC playbook (August 2026) stores each `intent.md`, a markdown proto-spec of an idea, in a shared version-controlled location called the intent home. These are the choices a platform or engineering team faces when setting it up, which the playbook treats as a one-time task.

**Which location fits?**
- If there is a single product, use an `intent/` folder in the product repo. It is the simplest home, and the artifacts sit next to the code derived from them.
- If the code is in a monorepo, the home is a directory.
- If intent spans many repositories, a dedicated intent repo is worth its overhead. The playbook says it is worthwhile only in that case.

**Who may write?** A technical team member stands up the home and makes this decision.

**What if contributors don't know git?** They needn't use it directly. With a connector to the version-control system (e.g. GitHub), Claude commits markdown files for them from claude.ai or Cowork.

**What serves as governance evidence?** The committed `intent.md` does, since the git history of the home logs its author, timestamp and full revision history. The product owner's accept or reject decision for Stage 2: Design appears as the merge or the closing review.

**Should the merge start the design pass?** It should eventually. The playbook advises running the prompt that produces `spec.md`, the requirements and design spec, by hand at first and then codifying it as an organization-level slash command. After that, acceptance of `intent.md` becomes the trigger: a non-interactive job fires on the merge, loads the organization's skills and commits `spec.md` as a pull request. The product owner then first becomes involved at the review.